Tournament organizers are waiting on an esports platform's bracket agents, and a manager asks to reopen the blocked tool addresses right after the downgraded server boots. The operator says that step comes last.

The platform is rolling self-hosted Claude Managed Agents back to a release with workload authorization grants, the beta feature that gets each agent an OAuth access token through a `wag` vault credential. For the rollback, the hosts of `wag` credentials and authorization servers were removed from the `mcp` lists, `CMA_MCP__ALLOWED_HOSTNAMES` and any other setting that blocked startup. The order is:

1. Set `agent_identity.wag`.
2. Replace each missing or changed `wag` credential.
3. After a restore, repeat deletions made after the backup, and stop again any agent access that had been stopped.
4. Only then, put the hosts back wherever they were removed.

A session whose `wag` credential is missing calls its MCP server with another credential or none.